**Q: Once my resume request to Claude goes out, I figure the reply is as good as done. I only need to check the first stream, right?**

No, the second stream can also fail to finish. Check its `stop_reason`, the value that says why Claude stopped writing, just as you would for the first. With the Python SDK, read it inside the resumed stream's `with` block, after the `stream.text_stream` loop:

```python
end = stream.get_final_message().stop_reason
if end != "end_turn":
    raise RuntimeError(f"incomplete: {end}")
```

Only `"end_turn"` means Claude finished. Treat any other value, such as `"max_tokens"`, `"refusal"` or `None`, as incomplete. When the error is raised, your app can offer to send the user's question again. Resuming a Messages API stream from saved text works for text only, on Claude 4.6 and later models.